Why would Claude still reach a repository in a Slack channel whose Bundle was just removed? The likely reason is a second attachment. A Claude Tag Bundle (a named set of access such as repositories and connectors) that is attached to a workspace also reaches that workspace's channels, so removing the channel's attachment leaves the workspace route open. Looking up where the Bundle is attached shows each attachment, called a Bundle target, and gives the ID needed to delete it. This applies to the Claude Tag API beta, available only to Claude Enterprise organizations.